A protocol writer is describing a trial's extra outcomes, a pain score and a monthly walking test, and is unsure what to say about each before naming any statistical method. Section 9.4.3, Analysis of the Secondary Endpoint(s), of the FDA clinical protocol template answers this. The template is part of the clinical-trial-protocol skill in Anthropic's anthropics/healthcare repository.

For each secondary endpoint, the protocol first notes whether its analysis depends on the findings of the primary endpoint. It then defines the measurement or observation and describes how it is calculated, if that is not readily apparent. Next comes the scale: nominal/binary/categorical, ordinal or interval. Finally, the writer states whether the endpoint is measured as a single endpoint/summary measure or as a repeated measure. He works through these items once for the pain score and once for the walking test.